**Troubleshooting: requests for a linked customer return 403 or 401**

*Applies to:* Linked billing in Claude Platform OAuth (beta), where your app's requests can be billed to a customer's Claude organization through a connection to their user profile.

*Symptom.* Requests that bill one customer fail with `403 user_profile_billing_not_authorized`. Requests sent with that customer's access token may fail with `401 authentication_error` instead.

*Possible cause.* These are the errors that follow an unlink. The cutoff typically arrives within about 10 seconds of the unlink, regardless of who performed it. You may see some requests succeed around that moment, because those already in progress run to the end and are charged to the customer.

*What to look at.* On the User profiles page in the Claude Console, a member with the Admin role sees the profile marked **Unlinked**. The profile still exists, because unlinking doesn't delete it. The OAuth tokens of the ended connection have stopped working and can be removed from your secret store.

*Fix.* Send the customer to approve your app again, using the user profile they already have. No unlink step is needed, since the connection is already over. Avoid creating a fresh profile, which would divide the customer's usage history. Billing to the customer comes back only after your app exchanges the code from the new approval.

*In the meantime.* Setting `bill_to: "self"` lets you keep serving the customer, with your own organization paying for those requests.